`CLAUDE_CODE_RESTRICTED` and `CLAUDE_CODE_EVEN_MORE_DANGEROUSLY_SKIP_PERMISSIONS` are read by Claude Code only from the launch environment, the environment you start it from. The same is true of `CLAUDE_CODE_PROJECT_DIR_NAME`, which requires v2.1.234 or later, and of `CLAUDE_CODE_WARN_DISK_FREE_GIB` and `CLAUDE_CODE_WARN_MEMORY_FREE_GIB`, which require v2.1.304 or later. Placing any of the five in the `env` key of a user, project, local, or managed settings file has no effect, because Claude Code ignores them there.